**Two header values shared by every platform for Send Events**

Moving a request that posts events to a Claude Managed Agents session from the Claude API to Claude Platform on AWS, or to Google Cloud (Anthropic managed), leaves the version and beta values untouched in Anthropic's examples. The operation, Send Events, is in beta. All three example calls carry the version `2026-10-21` and the beta identifier `managed-agents-2026-04-01`. The version goes in the `anthropic-version` header, and the beta identifier goes in the `anthropic-beta` header:

```
anthropic-version: 2026-10-21
anthropic-beta: managed-agents-2026-04-01
```